A developer at an accounting practice tidied up the title of his agent's memory container yesterday. Today, in a freshly started session, the folder path written into the agent's instructions no longer matches the folder the agent sees.

The rename explains it. In the Claude API, a memory store attached to a session through `resources[]` is mounted as a directory that the agent can read and write, under `/mnt/memory/`. When he changed `name` through the beta Update a Memory Store endpoint, `POST /v1/memory_stores/{memory_store_id}`, the change reached that directory as well: sessions created after the change use the new name for it.

He should find every prompt or script that spells out the old directory name under `/mnt/memory/` and update it for new sessions. For future renames, he can change those references at the same time as the store's `name`.